**Controlling each continuation yourself**

An application that does not let the SDK continue paused turns runs the cycle on its own. Its first Claude API request switches the feature on, and every paused response yields a token that goes back in the next request, until the turn is over. This is manual resuming in the Resumable Messages beta. Whether manual or automatic, any client-side limit on a whole request's duration needs to be at least the server timeout, or the client may stop waiting before the response arrives.